# Design note: Claude Enterprise visibility in an existing security stack

**Goal.** Monitor Claude alongside other applications. Security and compliance platforms have built integrations on the Claude Compliance API for this purpose, so Claude activity can flow into the dashboards and workflows a team already has. The API is open to Claude Enterprise plans and Claude Platform customers; this note covers Claude Enterprise.

**Inputs used here.** Two kinds of Claude Enterprise data matter for this design. Conversation content includes chats, uploaded files and projects. The activity feed is a set of events covering user logins, admin actions and configuration changes.

**Option A: data layer.** Beacon Security's Claude connector ingests Claude Enterprise activity and compliance data, then normalizes and enriches it. The result is available to security agents, SIEMs (security information and event management systems), data lakes and compliance archives.

**Option B: asset view.** Axonius brings Claude Enterprise into the Axonius Asset Cloud. Directory and access artifacts are reconciled against the other assets and exposures in the stack, which surfaces coverage gaps, drift and identity risk.

**Option C: usage inventory.** aizome discovers and inventories how an organization uses Claude, including users, agents, projects, skills, MCP (Model Context Protocol) servers and connectors, and it produces audit reports.

**Option D: supply chain view.** Apiiro reads the Compliance API activity feed to show which AI coding agents, MCP servers, skills and plugins are active. It correlates that activity with its software supply chain risk model to surface unsafe or unauthorized components.

**Selection.** Option A fits when the destination is a SIEM or data lake. Option B addresses access and identity, Option C lists what is in use, and Option D flags risky components.